Each upgrade of the Zoom Meeting SDK for macOS should be followed by validation of three feature paths in the integration: immersive, share and annotation. The recommendation applies to every upgrade, and it is the last of three practical steps given by the Meeting SDK macOS Guide, which is part of the partner-built Zoom plugin for Claude in the GitHub repository anthropics/knowledge-work-plugins.